Over two years, every colleague has added a favorite chart to the team's shared screen, and Amara, who leads product operations, now has to prune it. The metrics-review skill in Anthropic's product-management plugin gives her a limit and a test.

The limit is 5-10 metrics that matter, since, in the skill's words, "A dashboard with 50 metrics helps no one." Removed metrics are not lost, because everything else goes into a detailed report. The test is actionability: every metric on a product dashboard should be something the team can influence, and one the team cannot act on does not belong there.

Amara goes chart by chart, asking whether the team can influence each number. Those that fail come off. From the rest she keeps the 5-10 most important and moves the others to the report.